Ferry timetables are all that an island-hopping planner needs, but the pages pull in content from unrelated hosts. The Python agent uses the Anthropic SDK's beta browser toolset with a Playwright driver, and its URL policy covers only `navigate`. A request hook can reuse the policy's function, shown here with placeholder hosts as an example that isn't production grade:

```python
import re
from urllib.parse import urlsplit

ALLOWED_HOSTS = ("example.com", "iana.org")
SCHEME_PREFIX = re.compile(r"[a-z][a-z0-9+.-]*:", re.IGNORECASE)


def is_allowed(url: str) -> bool:
    if url.lower() == "about:blank":
        return True
    with_scheme = url if SCHEME_PREFIX.match(url) else f"https://{url}"
    try:
        parts = urlsplit(with_scheme.replace("\\", "/"))
    except ValueError:
        return False
    host = parts.hostname or ""
    listed = any(host == name or host.endswith(f".{name}") for name in ALLOWED_HOSTS)
    return parts.scheme in ("http", "https") and listed


class MyBrowser(BetaAbstractBrowserToolset20260801):
    ...

    def _guard(self, route):
        if not is_allowed(route.request.url):
            return route.abort("blockedbyclient")
        route.continue_()
```

Register the method on the browser context with `context.route("**/*", self._guard)`. Playwright then calls it before requests, and refused ones are aborted. WebSocket handshakes, service-worker requests and redirect hops bypass this hook, so the container still needs egress rules.